As a warehouse coordinator, Bashir passes supplier problem reports to his team all day. He wants each one to arrive with an urgency tag and a short analysis on top, and he wants to see later which originals he already sent along. He is exploring Anthropic's email-agent demo in the claude-agent-sdk-demos repository.

The demo's action-creator skill describes a matching pattern for one-click chat actions, called email forwarding with enhancement. The action gets the email, runs an AI analysis with `context.callAgent`, and sends a forward whose subject starts with the priority in brackets and whose body holds the analysis followed by the original text. It finishes by labeling the original.

```typescript
const email = await context.emailAPI.getEmailById(emailId);
const analysis = await context.callAgent({ /* analyze */ });
await context.sendEmail({
  to: "team@company.com",
  subject: `[${priority}] ${email.subject}`,
  body: `AI Analysis:\n${analysis}\n\nOriginal:\n${email.body}`
});
await context.addLabel(emailId, "FORWARDED");
```

The `FORWARDED` label is what marks Bashir's handled reports.